The Grafana (self-hosted) plugin for Claude Code is used by installing it, configuring the Grafana URL and service account token, and then writing prompts in natural language. Its marketplace listing suggests five examples:

- "Show me all dashboards related to API latency"
- "Query Prometheus for the p99 request duration over the last hour"
- "Create an alert rule for when error rate exceeds 5%"
- "Search Loki logs for errors in the auth service"
- "List all active incidents and their current status"